**Q: Our professor already entered our state when she set up the legal-clinic plugin, so I assume I can rely on it for local court details. Am I wrong?**

Yes, that assumption goes too far. The legal-clinic plugin in Anthropic's claude-for-legal repository does know your clinic's state from setup, but local court quirks change. The plugin's onboarding skill for students, `/ramp`, lists checking jurisdiction-specific details among its verification habits and tells students to "double-check against current local rules." When a draft or other output depends on how a particular court does things, compare it with that court's local rules as they stand now before relying on it.